An engineer building a research agent notices that when it reaches for a website it is not allowed to visit, it gets only a bare connection failure and no explanation.

The openshell-policy project in Anthropic's claude-quickstarts repository saw the same on NVIDIA OpenShell 0.1.2 with the docker driver. From a sandbox with no rule allowing it, it ran `curl https://example.com/` and got, immediately:

```
curl: (7) Failed to connect to example.com port 443
```

The supervisor logged:

```
NET:OPEN [MED] DENIED … [reason:transparent_tcp_policy_denied]
```

OpenShell's logging docs describe something else: the HTTP CONNECT proxy answering a denial with an HTTP error (403) and a JSON body that a client or agent can read for the reason. The connection was refused instead, so agents got no structured reason for the denial.